# Code review: reading a result in the Python Claude Agent SDK

In this submitted helper, `messages` is the stream returned by a single-shot `query()` call.

```python
from claude_agent_sdk import ResultMessage

async def report(messages):
    async for message in messages:
        if isinstance(message, ResultMessage):
            print(message.result)
            print(f"${message.total_cost_usd:.2f}")
```

**Comment 1: `subtype` is ignored.** It is the primary indicator of how the loop ended. Besides `success`, it can be `error_max_turns` (the `maxTurns` limit), `error_max_budget_usd` (the `maxBudgetUsd` limit), `error_during_execution` (an interrupting error such as a cancelled request) or `error_max_structured_output_retries` (no valid structured output within the retry limit, after every attempt failed validation or a model fallback retracted the finished output without a successful retry). Only `success` provides `result`.

**Comment 2: `success` can hide a failure.** After a failed API request, such as a rate limit or failed sign-in, the subtype remains `success`, `is_error` is true, and `result` holds error text that may be empty.

**Comment 3: the cost may be `None`.** Every subtype carries `total_cost_usd`, `usage`, `num_turns` and `session_id`, but Python types `total_cost_usd`, `usage` and `model_usage` as optional. A session crash can also yield no result at all, or an `error_during_execution` result with a null `stop_reason` and possibly zeroed costs.

**Comment 4: no try block.** After yielding an error result, single-shot `query()` deliberately raises with the failure text, for example `Reached maximum number of turns`, and the Claude Code process exits nonzero.

```python
async def report(messages):
    try:
        async for message in messages:
            if isinstance(message, ResultMessage):
                if message.subtype == "success" and not message.is_error:
                    print(message.result)
                else:
                    print("Failed:", message.subtype, message.session_id)
                if message.total_cost_usd is not None:
                    print(f"${message.total_cost_usd:.2f}")
    except Exception as error:
        print("Query ended with:", error)
```